**No Helm CLI here: we apply our Claude Enterprise MCP tunnel through Kustomize, and another team uses Argo CD. How do we each print the CA fingerprint?**

Both teams use the Helm command. Argo CD and `kubectl apply` installs, Kustomize included, follow the Helm instructions wherever the tool has none of its own. On release 3.0.0 or later, this reads `ca.crt` from the `mcp-tunnel` secret in the `mcp-tunnel` namespace:

```bash
kubectl -n mcp-tunnel get secret mcp-tunnel -o jsonpath='{.data.ca\.crt}' | base64 -d |
  openssl x509 -noout -fingerprint -sha256 | cut -d= -f2 | tr -d : | tr A-F a-f
```

Substitute your install name if it differs. An install with your own server certificate is the exception: fingerprint the `ca.crt` of the certificate authority (CA) that signed its deployed `tls.crt`. Check every install before a revocation, because installs still using a revoked CA fail requests immediately.